Traffic on a dog-walking marketplace's assistant is hard to classify. Owners ask about a single booking, while operations staff ask for schedules across a whole neighbourhood. The developer has been guessing from a few hand-picked chats whether scripted tool calls would save money.

Scripted calls are programmatic tool calling on the Claude API: Claude invokes tools from code in a code execution container (`code_execution_20260120` or later). It adds a small fixed overhead and can save a lot on tool-result tokens and round trips, so the outcome depends on workload shape. For unclear cases, measure before enabling it broadly:

1. Collect a representative sample of real traffic, with both kinds of request.
2. Run it without `allowed_callers` on the tools, which keeps them direct-only.
3. Run it again with the code execution tool version listed in `allowed_callers`.
4. Compare billed input tokens between the two runs.